Action names are what the rules in your own authorization service (also called a policy engine) allow or deny when that service controls access to self-hosted Claude Managed Agents in place of the built-in roles. Release 0.20.0 renames some of these actions and splits others into narrower ones. A rule that denies an old name doesn't deny its new name, so rules left as they are can silently grant more access than you intend. Update the service before you upgrade the servers to keep access the same.